The owner of a mid-sized accounting practice asks a direct question during a vendor call: if software does the investigating, does a person still look at the serious findings? At eSentire, a managed detection and response provider whose Atlas platform uses Claude for autonomous investigations, the answer is yes. Anthropic's case study on the company says senior analysts review and act on every critical finding, providing a trust layer that automation alone doesn't provide. The work is divided by kind. The AI analyzes every signal at depth, which frees the human team for the judgment calls that matter most: customer engagement, containment decisions, and remediation strategy.